**`@modelcontextprotocol/sdk` versus `@modelcontextprotocol/server` for tool icons**

`@modelcontextprotocol/sdk` is version 1 of the MCP TypeScript SDK and the one used by the MCP Apps quickstart. It doesn't send a tool's `icons` through `registerTool` or `registerAppTool`. Developers on version 1 have two options for an MCP App icon in Claude: declare it in `serverInfo`, which gives all their apps one icon, or answer `tools/list` themselves. Version 2, `@modelcontextprotocol/server`, sends tool icons through `registerTool`, and through `registerAppTool` in JavaScript.